Tomás maintains an internal wiki for a media company and wants a page on Claude models that have been withdrawn. His Terraform lookup never shows any. He is using the `anthropic_models` data source of the Anthropic Terraform provider, and the explanation is its default: when the optional `model_lifecycle` argument is omitted, the list contains the `active` and `deprecated` models. Models in the `retired` stage appear only when `retired` is requested explicitly.

```hcl
data "anthropic_models" "withdrawn" {
  model_lifecycle = ["retired"]
}
```

`model_lifecycle` is a List of String with up to 3 values, and it keeps models in any of the given stages: `active`, `deprecated` or `retired`. Listing all three returns models from every stage. An empty list does not restore the default, because an empty list matches nothing.